In Anthropic's Claude for Financial Advisors plugin, the portfolio-rebalance-review skill ranks the possible governing references for a drift, risk or concentration figure. The band in the client's IPS (investment policy statement) comes first. Next is the risk profile of the model portfolio assigned to the household. Last is a risk tolerance the household has actually stated, captured in meeting notes by the meeting-intelligence tool or the CRM. If none of the three is on file, Claude is told to say "no stated reference on file" instead of presenting the figure bare or inventing a reference.